A university lab coordinator faces the same turnover every term: new students join the lab's Claude workspace, some entries need changes, and graduates leave. He wants to script it.

The Claude API beta reference splits workspace membership across two paths. The first covers the members as a group, and the second covers one person:

```
GET    /v1/organizations/workspaces/{workspace_id}/members
POST   /v1/organizations/workspaces/{workspace_id}/members
GET    /v1/organizations/workspaces/{workspace_id}/members/{user_id}
POST   /v1/organizations/workspaces/{workspace_id}/members/{user_id}
DELETE /v1/organizations/workspaces/{workspace_id}/members/{user_id}
```

These are List Workspace Members, Create Workspace Member, Get Workspace Member, Update Workspace Member and Delete Workspace Member. `POST` has two meanings: without a user ID in the path it creates a member, and with one it updates that member. The coordinator uses the create call for incoming students and the `DELETE` call for graduates.